# How to measure command usage with Claude Code's OpenTelemetry events

The `claude_code.user_prompt` event shows which commands a team invokes in Claude Code.

1. **Export events.** Enable telemetry and a logs exporter.

   ```bash
   export CLAUDE_CODE_ENABLE_TELEMETRY=1
   export OTEL_LOGS_EXPORTER=otlp
   export OTEL_EXPORTER_OTLP_PROTOCOL=grpc
   export OTEL_EXPORTER_OTLP_ENDPOINT=http://localhost:4317
   ```

2. **Select the events.** Filter on `event.name` equal to `"user_prompt"`. Each one records a submitted prompt, and turns that Claude Code starts on its own are included. The events carry `prompt_length`, an ISO 8601 `event.timestamp`, and the per-process `event.sequence` counter.

3. **Keep command invocations.** `command_name` is set when the prompt invokes a command.

4. **Group by origin.** `command_source` is `builtin`, `custom`, or `mcp`. There is no plugin value: a command that a plugin provides is reported as `custom`.

5. **Group by name.** Built-in and bundled commands, `compact` and `debug` among them, appear under their own names. An alias such as `reset` is emitted as the user typed it rather than under the canonical name, so merge aliases in your query if you want one total per command.

6. **Reveal the remaining names if needed.** By default the names of custom, plugin, and MCP commands collapse to `custom` or `mcp`. To receive the real names, add:

   ```bash
   export OTEL_LOG_TOOL_DETAILS=1
   ```

7. **Avoid keying the report on `message.uuid`.** That attribute normally holds the UUID of the resulting user message in the persisted transcript, but command dispatches omit it because they can produce zero or many messages.